**Can a nightly batch job be charged to each linked customer?**

*Planning stage. We'd like to run overnight summaries through Message Batches and have every customer pay for their own share via linked billing.*

That design won't work. Under Claude Platform linked billing, a beta feature of the Claude API, a request inside a Message Batch can't bill a customer. If you try, that request's batch result is `errored`, carrying `invalid_request_error` with no error code, so look for the failure in the results.

The fix is to send the request billed to your own organization. Two limits apply. A customer's access token isn't accepted on Message Batches, so use your operator service account. And an organization that Anthropic has limited to billing customers can't use Message Batches at all.